Finding out which methods a Zoom SDK listener class still needs can be done by hand, by search or through the compiler. Reading an interface header manually reveals required methods by their `= 0` marker. Running grep over the SDK headers lists those declarations. A failed build names whatever was left unimplemented. These three approaches come from the Zoom plugin's "Virtual Method Implementation Guide" for the Windows Meeting SDK.